Six tools named for annotation and auto-labeling become available to an AI agent through one computer vision plugin in the Claude marketplace. Two are named for annotation batches (`annotation_batches_get`, `annotation_batches_list`), one for annotation jobs (`annotation_jobs_create`) and one for saving annotations (`annotations_save`). The remaining pair, `autolabel_start` and `autolabel_job_get`, covers auto-labeling. The plugin that includes all six is Roboflow.